**Case-insensitive header merging and duplicate lines**

Case-insensitive header merging, introduced in version 1 of the Anthropic Python SDK, treats two spellings of one header name as the same header. As a result, giving the name in two casings, for example once in `default_headers` and once in `extra_headers`, does not put two header lines on the request the way it did in `0.x`. One entry replaces the other. Code that depended on the duplicate should send a single comma-joined value.

```python
client.messages.create(..., extra_headers={"X-Example": "first,second"})
```